**Quick spec check on Claude Sonnet 5: input types, output types, window size, how recent?**

Input can be text and images, while output is text only. You can hand Claude Sonnet 5 a picture of a chart along with a written question, and the reply comes back as text.

Its context window is 1M tokens.

For recency, two dates are published, and for this model they match. The training data cutoff is January 2026, and so is the reliable knowledge cutoff, meaning the date through which the model's knowledge is most extensive and reliable. Neither should be confused with the release date, June 30, 2026, which is several months later.